**What "fixed" means for Anthropic's IP addresses**

Anthropic's fixed IP addresses, both the inbound ones that your network connects to and the outbound ones that Anthropic connects from, don't change without notice. That commitment applies to the listed addresses and not to all traffic. On Claude Platform on AWS, and on some other clouds and regions, certain calls come from addresses that aren't listed, and those addresses can change.